Repeated saves accomplish nothing for a certain kind of Amazon S3 bucket refused under **Safety Case and Transcript storage** in Enterprise Frontier Safeguards (beta). It has to be replaced: select a new bucket under that setting and under **Sealed Safety Data storage**, then save. Never update the old bucket's setup with the setup file. Claude Platform on AWS users consult their Anthropic account team before any other step. A dialog-supplied file that has fixed role names also goes unrun and calls for the account team. You recognize such a bucket by its fixed role names, for example `anthropic-efs-ingest`.